**Q: First time writing my own conversation loop against the Claude API, targeting `claude-fable-5-2`. Which habits should I build in from day one so I don't hit 400s over thinking blocks?**

A: Those 400s come from the prefix check, which on Claude Fable 5.2 and Claude Mythos 5.2 rejects a request if anything before a thinking block has changed since the model produced it. Three habits address it:

- Treat `messages` as append-only. Never change, reorder, or remove an earlier message.
- Fix `system` and `tools` at the start, and send them unchanged for the whole conversation.
- Store each assistant turn exactly as the API returned it, and send it back with every block present and in the original order.

Saving only the visible text of a reply breaks the third habit.